**Same steps, weaker guarantee**

Whether or not the Claude API validates tool input before streaming it, a client assembles that input the same way, by concatenating string fragments and parsing the result at the end of the block. Only the trust that can be placed in the finished string differs. In standard buffered streaming, each parameter value is buffered and validated before it is sent back. When validation is skipped, fragments go out unchecked and may add up to invalid JSON. That unvalidated mode is fine-grained tool streaming, which a tool opts into with `eager_input_streaming` set to `true`.